Suppose a dashboard refresh is timed for five minutes after an hourly agent monitor is due to fire. That margin is too thin on Claude Managed Agents (beta), because the monitor's run may not even have started until 9 minutes past the hour. Scheduled deployments, which create agent sessions on a cron schedule, are jittered for load distribution: at most 15% of the gap between runs, floored at 5 seconds and capped at 9 minutes. The timestamps the team planned around come from `schedule.upcoming_runs_at`, a field that reports the schedule exactly as configured, without jitter.